**Q: What's the first change the StockPilot workshop has you make, and how do you check it worked?**

Cycle 1 of the StockPilot workshop targets policy that lives in two places. You ask Claude Code, "where does `LEGACY_PROMPT` duplicate `notify-templates/SKILL.md`?" and then "What policy lives in both places?" The suggested decision is to swap to `SHORT_PROMPT` in `agents/starter/agent.py` and enable two skills, `notify-templates` and `weekly-report`. After redeploying, verify with task F3, the batch low-stock alerts:

```bash
uv run evals --agent starter --task F3
```

Task R9, the weekly report, also flips with this change, but it takes about 8 minutes, so the workshop says to skip it.